**Dropped publishes and single-field removals for Claude Code artifacts**

A connection that dropped after a publish had already reached claude.ai used to end in either a failure or a duplicate version. From Claude Code 2.1.273, dated September 15, 2026, such a publish was safely sent again. That version also ended the need to rewrite an entire database document just to delete a single field from it, since an update could now remove the field alone. These two improvements belonged to artifact publishing and artifact database writes.